Stock-based compensation is added when retained earnings are rolled forward: Prior Retained Earnings plus Net Income plus SBC, less Dividends, less balance sheet Retained Earnings, has to equal 0. That test is named the RE Roll-Forward. Separately, the deferred tax asset computed in the NOL (net operating loss) schedule, minus the deferred tax asset on the balance sheet, must also be 0, under the name DTA Tie-Out. Anthropic includes both in the check formulas of the 3-statement-model skill's formula reference in anthropics/financial-services.